A travel coordinator at an events company complains that Claude has stopped showing maps and photos from outside services in its answers. A colleague adds that an artifact he built can no longer use the team's connectors. The admin on duty wants to confirm whether these were deliberate changes.

She can look them up with the Compliance API endpoint `GET /v1/compliance/activities`, reading the `updates` array of each `ClaudeOrganizationSettingsUpdated` activity. Changes to whether Claude may display maps, images and other visual content from third-party services are logged as `third_party_interactive_content_enabled`. Changes to whether artifacts may use connectors are logged as `artifact_connectors_enabled`.

```json
{
  "type": "artifact_connectors_enabled",
  "previous_value": true,
  "current_value": false
}
```

These are independent settings, so she needs to search for both. The value fields are optional and may be null.